One more call to Claude on the way to an answer can mean a longer wait for the customer. A Claude support chatbot takes on this extra call, and the latency it may add, when the initial query is first sorted and then sent to a specialized conversation with its own tools and system prompts. This is the drawback of routing through a separate intent classifier.